**Q: I want Claude on Bedrock to call functions in my own backend, sometimes several at once and sometimes over a few rounds. Does the Academy course handle that, and how are the functions described?**

That is the job of the "Tool use" module in Claude Academy's "Claude with Amazon Bedrock" course, which has 13 lessons. It teaches extending Claude with custom tools and functions. You build apps with function calling, multi-turn tool interactions and batch tool calling, which line up with the cases you describe, and you also learn to use built-in utilities. As for describing your functions, the course teaches designing and integrating custom tools using JSON Schema. Basic knowledge of handling JSON data is one of its prerequisites.